**Q: I work for a government regulator and need to reach Anthropic, the company behind Claude. Is there a direct line for officials?**

Yes. Anthropic has a designated point of contact for authorities and regulators, and government authorities and regulators can use it to contact Anthropic directly by email. The dedicated address is listed in the Claude Help Center article titled "Point of Contact for Authorities and Regulators." That address is reserved for government authorities and regulators seeking a point of contact, for official requests for information or documentation, and for governmental submissions to remove content. As a regulator looking for a way to reach the company, you fall within the first of those purposes.